**Q: Can a web fetch tool filter in the Claude Messages API list a tool that I declared in an earlier request but left out of this one?**

No. Each entry in a tool filter's `tools` list is a `WebFetchURLSourceToolReference`, and it must name a tool declared in the same request's `tools[]`. Tool filters belong to `WebFetchURLSources`, the object that decides which sources contribute URLs that web fetch may fetch. An entry has two fields: `type`, which is `"tool_reference"`, and `name`, a string. For a tool of your own called `search_docs`, the entry looks like this:

```json
{"type": "tool_reference", "name": "search_docs"}
```

That entry is valid only when `search_docs` also appears in the request's `tools[]`.